**Why do two input token counts on the same span disagree?**

*Q: One Claude Code span shows a small `input_tokens` and a much larger `gen_ai.usage.input_tokens`. Aren't they aliases?*

They aren't, because they treat the prompt cache differently. On the `claude_code.llm_request` span in the tracing beta, `input_tokens` leaves out tokens read from or written to the prompt cache. Those are reported separately as `cache_read_tokens` and `cache_creation_tokens`. `gen_ai.usage.input_tokens` includes cache reads and writes, so adding the cache counts on top of it would count them twice.

The four `gen_ai.usage` attributes require Claude Code v2.1.331 or later: `gen_ai.usage.input_tokens`, `gen_ai.usage.output_tokens`, `gen_ai.usage.cache_read.input_tokens`, and `gen_ai.usage.cache_write.input_tokens`. On earlier versions, work from `input_tokens`, `output_tokens`, and the two cache counts.